**Long responses stop after the same number of seconds**

*Weird one: Claude Code works through our Claude apps gateway on Google Cloud, but long streaming answers keep dying at what looks like the exact same elapsed time. What's cutting them off?*

A cutoff at a fixed duration points to the request timeout of the front end sitting before the gateway. The default depends on where the gateway runs:

- **GKE:** the load balancer backend service behind GKE Ingress defaults to 30 seconds. Attach a BackendConfig with a raised `timeoutSec` to the gateway Service.
- **Cloud Run:** the default is 300 seconds. Deploy with `--timeout=3600` on the `gcloud run deploy` command.

If streams end at about half a minute on GKE, or about five minutes on Cloud Run, you are hitting the platform's default timeout.